**Glossary: six terms from Claude Platform on AWS**

**Claude Platform on AWS.** The Anthropic platform, including the Messages API, reached through an AWS account. Anthropic operates the stack, while AWS supplies authentication, IAM-based access control, and billing integration.

**Data processor.** The party that processes what is sent to the model and what comes back. For inference inputs and outputs on Claude Platform on AWS, that party is Anthropic. AWS processes billing and identity metadata.

**Claude in Amazon Bedrock (`bedrock-mantle`).** A separate offering in which AWS operates Claude and serves the Messages API at `/anthropic/v1/messages`. An organization that needs AWS as its sole data processor uses this offering, because Claude Platform on AWS places inference data with Anthropic.

**Managed policy.** A ready-made IAM policy that AWS provides for a common access pattern. Five exist for Claude Platform on AWS: `AnthropicFullAccess`, `AnthropicReadOnlyAccess`, `AnthropicInferenceAccess`, `AnthropicLimitedAccess`, and `AnthropicSelfHostedEnvironmentAccess`. Three of them (`AnthropicFullAccess`, `AnthropicReadOnlyAccess`, and `AnthropicLimitedAccess`) already include `sts:GetWebIdentityToken` and `sts:TagGetWebIdentityToken`, the two AWS STS actions required of every API caller under either SigV4 or API key authentication.

**AWS Marketplace.** The billing channel for Claude Platform on AWS, and the place where a customer manages the subscription and its billing. AWS is the invoicing party. Negotiated discounts and Marketplace private offers do not transfer automatically between Bedrock and Claude Platform on AWS, so commercial terms are arranged with an Anthropic account representative.

**Claude Consumption Unit.** A unit that appears in the pricing of Claude Platform on AWS. Anthropic's pricing information for the offering lists the Claude Consumption Unit rates.